**Terraform shop here. A teammate already applied the setup file for our Claude EFS bucket. Do I redo the "Create in AWS" step?**

You don't. If that step's file has already been run, go directly to **Test setup**.

**Create in AWS** is a step in the Claude Console's **Connect storage** dialog, where you set up customer-owned storage on Amazon S3 for Enterprise Frontier Safeguards (EFS, in beta). It covers the AWS resources behind the bucket that will hold a workspace's Sealed Safety Data, and it has three options: **CloudFormation**, **Terraform**, and **Your own tooling**. Someone who hasn't run the file yet selects one of them, then updates the cloud organization's policies, creates the bucket and its encryption key, and creates the roles that give Anthropic access. Your teammate's Terraform apply was the run of that file.